**Why switching accounts brings back Claude Code's approval dialog**

Signing in to the same organization with a different account can make Claude Code ask again about server-managed settings, as can a change to the settings that need approval. Both triggers apply in sessions where Claude Code asks for approval. The reason is that only one approval is kept for each organization, and the latest account to approve holds it. This per-organization memory is used when the settings fetch relies on the keyless Console sign-in or on a claude.ai login stored through `claude auth login` or `/login`.